Speed alone is the easy part of tuning a Claude agent; keeping the intended behavior while getting faster is the harder part. For that reason, measurement comes before optimization. A developer needs an eval that times the agent and also fixes a quality bar, so that each later change to a Claude API latency lever can be judged against it. This eval-first sequence is the approach taken in the Claude Cookbook's latency optimization notebook, published November 2, 2026.